**Re-running the same prompt every few minutes in Claude Code**

*I keep asking "is the deploy done yet?" by hand. Can Claude Code poll for me?*

Yes, with `/loop`, a skill bundled with Claude Code. Its form is `/loop [interval] [prompt]`, and it runs your prompt repeatedly while the session stays open. For a deploy check:

```
/loop 5m check if the deploy finished
```

Here `5m` is the interval and the rest is the prompt that gets repeated. The condition to remember is the open session: `/loop` repeats only while that session stays open. The alias `/proactive` runs the same skill, so `/proactive 5m check if the deploy finished` is equivalent.